# Permission controls in Claude Code, August and September 2025

Claude Code decides whether to use a tool on its own or to stop and request the user's confirmation. Four releases in the late 1.0 series changed how users shaped that decision and how they caught mistakes in their configuration.

Version 1.0.72, released August 11, 2025, added ask permissions. With this feature, a user opened `/permissions` and chose specific tools for which Claude Code would always request confirmation. A developer who wanted to approve each use of a particular tool could arrange that from inside the session.

A change on September 19, 2025 went in the other direction. Version 1.0.117 added `sed` to the auto-allowed commands in acceptEdits mode, meaning that it joined the commands permitted automatically there. The change applied to that one mode.

Two releases addressed configuration errors at different levels. Version 1.0.82 (August 16, 2025) introduced validation that prevented invalid fields in `.claude/settings.json` files. Version 1.0.97 (August 29, 2025) extended the `/doctor` command so that it validated the syntax of permission rules and suggested corrections. The first check concerned which fields a settings file contained, and the second concerned how a permission rule was written.

Applying a correction also became quicker. From version 1.0.90 (August 25, 2025), changes to a settings file took effect immediately, and no restart was required. On 1.0.97, then, a user could run `/doctor`, read the suggested correction for a malformed permission rule, edit the settings file and continue working in the same session.